In a music-production assistant on Claude Fable 5.1, reasoning vanishes right after a user loads a new synthesizer plugin mid-session. The message history is untouched, so the developer suspects a platform fault.

The cause is outside the messages. Preserved thinking on Claude Fable 5.1 ties each `thinking` block to more than the turns before it: its `signature` also records the top-level `system` prompt and the set of `tools`. When the plugin connects, the app adds its tools, and the grown list no longer matches what earlier blocks recorded. The app's habit of re-rendering the system prompt with the current track name breaks the match the same way.

Merely reordering the `tools` array is not an edit. What must stay steady across the conversation is the set of tools and the system prompt text.